**Decision guide: choosing a document type with the Engineering plugin's `documentation` skill**

Anthropic's Engineering plugin, in the repository anthropics/knowledge-work-plugins, includes a `documentation` skill that recognizes five kinds of document: README, API documentation, runbook, architecture doc and onboarding guide. The contents that the skill lists for each type help in picking the right one. Three of the choices are worked through here.

**Does the material concern endpoints?** Choose API documentation. The skill lists an endpoint reference with request/response examples, authentication and error codes, rate limits and pagination, and SDK examples.

**Does it explain how a system is designed and why?** Choose an architecture doc. Its four parts are context and goals, a high-level design with diagrams, key decisions and trade-offs, and data flow and integration points.

**Does it help someone get set up and find their way around?** Choose an onboarding guide. The skill expects it to cover setting up the environment, the key systems and how they connect, walkthroughs of common tasks, and who to ask for what.

Once the type is chosen, the request can use one of the skill's trigger phrases. Three of them name a document type: "create a README", "write a runbook" and "onboarding guide". The other two, "write docs for" and "document this", are general. An exact phrase is not the only route, because the skill's description also covers any situation in which the user needs help with technical writing, including API docs, architecture docs or operational runbooks.